Claude Cowork is Anthropic's product that extends the agentic capabilities of Claude Code to the chat interface people use to talk to Claude. In Anthropic's sample of its sessions from May 11–31, 2026, the category "meeting and conversation intelligence" accounted for 1.8% of sampled sessions, and customer support accounted for 0.8%. Both appeared in the study's 20-category taxonomy, far below the largest category, business process and operations, at 33.4%.